Porting a delivery-route explainer from PHP to Go, a developer searches for the option that kept her recorded prompts small enough for the company proxy. The old spelling turns up nothing.

The option is the Anthropic SDK's OpenTelemetry content limit, which caps how much prompt and response content a span (one step in a trace) holds in Full content mode. The default is 0.75 MB. Its base name is `traces.max_content_bytes`, and several SDK languages write it their own way:

| SDK language | Name |
|---|---|
| TypeScript, Java, PHP | `traces.maxContentBytes` |
| C# | `Traces.MaxContentBytes` |
| Go | `option.WithOpenTelemetryTracesMaxContentBytes()` |

Her PHP client used `traces.maxContentBytes`, and her Go client needs `option.WithOpenTelemetryTracesMaxContentBytes()`. When content exceeds the limit she sets, it is shortened and the span gets `anthropic.content.truncated` set to `true`.